A freelance developer asks her coding assistant to investigate, design and build a feature in one long conversation, and the work gets muddled. A best practice in Anthropic's November 2025 article on YC founders using Claude Code addresses this by separating research, planning and implementation into discrete sessions. Ambral's Jack Stettner advised: "Don't make Claude do research while it's trying to plan, while it's trying to implement. Use discrete prompts and make those into discrete steps." In practice, she starts a new Claude Code session for each major phase and passes forward only the distilled conclusions, not the entire context history. The article says this pattern prevents context contamination and lets each phase focus on its core objective. Stettner's own phases produce a long research document and then a plan in Markdown.